Every quarter, a crossword-generator startup runs a cleanup script that deletes Google Cloud KMS keys nobody on the team recognizes. This quarter's list includes the key that encrypts the data in its Claude Platform workspace, and a teammate suggests deleting it and plugging in a fresh one afterward.

That plan would lose data. With customer-managed encryption keys (CMEK), attaching a key to a Claude Platform workspace is permanent: the key can't be taken off the workspace, and a different key can't be substituted. Claude Enterprise follows the same rule for a key added to the organization. Should the key be deleted, the data it protects is beyond Anthropic's ability to recover.

The team should exclude this key from the cleanup script. Any question about which key to use has to be settled before attaching it on Claude Platform or adding it on Claude Enterprise.